Kwame maintains an internal library that wraps Claude for several teams. After he bumps the Anthropic Python SDK from `0.x` to v1, a handful of imports point at names that no longer exist: a PDF block type, some networking types and a file size constant.

Version 1 removed these deprecated names, and each has a replacement:

| Removed | Use instead |
| --- | --- |
| `anthropic.types.beta.BetaBase64PDFBlockParam` | `anthropic.types.beta.BetaRequestDocumentBlockParam` |
| `anthropic.Transport` | `httpx2.BaseTransport` |
| `anthropic.ProxiesTypes` | `httpx2.Proxy` |
| `anthropic._types.AsyncTransport` | `httpx2.AsyncBaseTransport` |
| `anthropic.lib.tools.agent_toolset.READ_MAX_BYTES` | `anthropic.lib.tools.agent_toolset.DEFAULT_MAX_FILE_BYTES` |

The transport and proxy types now come from `httpx2`, the API-compatible fork of `httpx` that v1 uses as its HTTP layer. The other two replacements stay in the same SDK modules as the names they replace. Kwame renames each reference, then runs `pyright` as a checklist for anything he missed.